Organization-wide totals hold steady while per-product figures shift when Claude Enterprise users take up Chat and Cowork unified, which brings Cowork's features into claude.ai chat. Overall active users, total cost, and total token usage stay as they were. What changes in the Claude Enterprise Analytics API is the attribution: once a user starts, their usage leaves chat and Cowork for the unified figures, while prior days are not reassigned. A cost or usage report filtered by product omits the relocated usage unless `chat_cowork_unified` is among the `products[]` values.